In the Zoom plugin for Claude, the "Probe SDK Preflight Readiness Gate" use case has a skill chain, meaning the list of plugin skills that the use case draws on. It has three entries. The first is `probe-sdk`. The second is a choice between `zoom-meeting-sdk/web` and `zoom-video-sdk/web`. The last is `zoom-general`. The use case itself concerns running Zoom's Probe SDK before user join/start flows to detect device, browser and network issues early.